**Pairing session: two engineers read the Field monitor deployment for Claude Managed Agents**

Tomás had `deployment-weekly-field-digest.yaml` open. It belongs to Field monitor, the quickstart agent that writes a weekly brief on a technical topic.

"Collapse the nesting and count what's left," Ingrid said.

He counted seven top-level keys: `name`, `agent`, `environment_id`, `vault_ids`, `initial_events`, `schedule` and `budget`. "None of these describes the job. Where does it say what to search?"

"In the Markdown body of `agent.md`. Sources, clustering, the rules about signal and the Notion output are standing instructions, so they live with the agent. The deployment links to that file and to the environment." She highlighted the top lines:

```yaml
name: Weekly field digest
agent: "./agent.md"
environment_id: "./environment.yaml"
vault_ids: []
```

"The key ends in `_id`, but the value is a path," Tomás noted.

"That's how this template fills it in. And the vault list is empty."

"So what gets a run started?"

Ingrid scrolled down:

```yaml
initial_events:
  - type: user.message
    content:
      - type: text
        text: |-
          Run your scan for the past 7 days and write this week's digest.
schedule:
  type: cron
  expression: "0 9 * * 1"
  timezone: America/Los_Angeles
```

"The `user.message` is the per-run trigger, a single sentence. The `schedule` block makes the deployment recur, and it takes three keys: `type`, `expression` and `timezone`."

Tomás read the expression aloud. "Minute zero, hour nine, weekday one. Mondays at 9:00."

"In `America/Los_Angeles`," Ingrid added, "because that's the zone the block names."